**Q: Testing my Claude eval harness: I fed in the reference answers and they scored badly. On another eval, blank outputs passed. What does each result tell me?**

They point to different faults. Feeding in reference answers is an oracle run, a known-good input that should score near 100%. When the oracle doesn't pass, either the harness or the grader is broken, so inspect both the code that runs the cases and the code that scores them.

Blank output is a null baseline, a known-bad input, as are a constant answer and the majority class. When the null doesn't fail, the grader is too lenient, since it accepts output that should earn nothing.

Fix either problem before the first full pass, and repeat both control runs through the whole pipeline to confirm the fix.